**Telling the Claude desktop app that the BLE link is encrypted**

A maker's device reports its encryption state to the Claude desktop app inside its reply to the `{"cmd":"status"}` poll. After the Bluetooth LE link becomes encrypted, the reply's `data` carries a true value. If the device doesn't bond, it can report `false` or leave the value out altogether. In the Hardware Buddy BLE protocol the field that holds this is `sec`:

```json
{ "ack": "status", "ok": true, "data": { "sec": true } }
```